Priorities are a part of a well-written Claude Tag request, the message that delegates a task to Claude in a workspace channel. The requester states what they care about in a good response. Examples include the audience, the level of polish, what to avoid, and which decisions Claude should bring back to the requester. When Claude faces a choice that the requester did not expect, these stated priorities help steer its judgment.